`eas-update`, a skill in the Expo plugin for Claude, is for configuring and using EAS Update, a paid EAS service. EAS Update handles over-the-air (OTA) JavaScript and asset updates, and the skill works with `expo-updates` and EAS CLI. Its description says to use it when setting up OTA updates or when running a command such as:

```
eas update:configure
```